The worker token is an example of a credential that a self-hosted Claude Managed Agents server generates itself: the server hands a worker a token along with each piece of work. Server-generated credentials are one of three sources that the server accepts. The others are credentials that you set or created and credentials that your identity provider issued. Anthropic is not a source. It issues none of the accepted credentials, and none of them is in its possession.